When an output needs repeated refinement, one approach is to have an AI agent produce a draft, have another agent check it against specific criteria, and send the feedback back so the first agent can revise. The loop stops in one of two ways: the output reaches the quality threshold, or the maximum number of iterations is hit. Anthropic calls this two-agent arrangement the evaluator-optimizer workflow in "Common workflow patterns for AI agents—and when to use them" (March 5, 2026).